**Q: `client.Beta.Organization.Workspaces.Delete` won't compile. Did I spell it wrong?**

The spelling isn't the problem. The beta `client.Beta.Organization.Workspaces` service in the Anthropic Go SDK has no `Delete` method; what it offers is `Archive`. Call it with a context, the workspace ID and an `anthropic.BetaOrganizationWorkspaceArchiveParams` value. The request is a POST to /v1/organizations/workspaces/{workspace_id}/archive, not a DELETE, and the result is a `*anthropic.BetaWorkspace`, the same type that `New`, `Get` and `Update` on this service return.

```go
// body is an anthropic.BetaOrganizationWorkspaceArchiveParams value
workspace, err := client.Beta.Organization.Workspaces.Archive(ctx, workspaceID, body)
```